# Troubleshooting: `Error: Workspace not trusted` from `claude ultrareview`

**Applies to:** the `claude ultrareview` subcommand in Claude Code, which starts an ultrareview (a multi-agent cloud code review, currently a research preview) from a script or CI job without an interactive session. It needs a claude.ai sign-in.

## Symptom

The command stops without reviewing anything, prints `Error: Workspace not trusted`, and returns exit code 1.

## Cause

The folder you ran the command in hasn't been trusted. Where the subcommand is able to ask, it puts the question to you:

```text
Trust <folder>? [y/N]
```

Typing `y` trusts the folder. Answering `n`, pressing Enter, or pressing Ctrl-C at this question ends the run with exit code 1. In some situations the question can't be asked at all, for example inside a CI job or when the output is sent to a file, and the subcommand then exits with the error.

## Fix

Add `--trust-workspace` to the end of the command:

```bash
claude ultrareview 1234 --trust-workspace
```

The flag trusts the current folder without asking, and the trust covers that single run. It requires Claude Code v2.1.309 or later. It takes no value, so a PR number such as `1234`, or a base branch, goes before it.

## Before you apply the fix

Whether you answer `y` or pass the flag, decide first whether you trust the code in the folder. Once a folder is trusted, git and Claude Code can run programs that are named in its git configuration and project settings. A checkout whose contents you don't trust should get neither the `y` nor the flag.